A technical writer named Owen bundles a very long style guide as a Markdown skill file and uploads it through the Create Plugin endpoint (`POST /v1/organizations/plugins`) of the Claude Enterprise Plugins API. The response shows `"reach": null`, though he expected the lowest rating because he added nothing but instructions.

The `reach` field rates how far a Plugin's served version reaches: `contained`, `privileged`, `remote`, or `null` when unclassified. A version is never rated `contained` when the frontmatter or text of a skill, command, or other Markdown file that could change the value could not be read or was past a size limit. Such a version comes back as `null` or `privileged`, or as `remote` if something else it declares, such as an MCP server, makes it `remote`. Owen's oversized file is one possible explanation, so he does not read the `null` as a sign that the Plugin is harmless.